Users of a grant-writing app see a "working" spinner even though the lead agent handed off its tasks a while ago and has said nothing since. The developer has begun polling each helper and combining the answers to decide whether anything is active. The app uses a multiagent session in Claude Managed Agents (beta), in which a coordinator and its subagents each run in their own thread.

Session status already aggregates thread statuses: if any thread is `running`, `session.status` is `running`. One busy subagent is enough, even while the coordinator is quiet, so the spinner is accurate. To find which helper is active, list threads with `GET /v1/sessions/{sid}/threads` and read each `status`. With dynamic workflows on, a workflow run (a job for work with many pieces) that is running also keeps the session `running`, even while none of its threads is working.